**`<subdomain>.<your-tunnel-domain>` and the path after it**

`<subdomain>.<your-tunnel-domain>` is the host of any Model Context Protocol (MCP) server exposed through MCP tunnels on Claude Platform (research preview). The path that follows comes from the upstream server, not from the tunnel, because the proxy in your network forwards it untouched. FastMCP's `streamable-http` transport serves at `/mcp`, giving a URL like this:

```
https://echo.YOUR_TUNNEL_DOMAIN_HERE/mcp
```

Other servers might use `/` or a custom path, so check the server's documentation.